On a dental-office appointment assistant, a product manager wants a friendly "You changed your mind" message whenever an office backs out of paying for its own Claude usage. The plan is to show it each time the app gets `access_denied`.

That assumption is too narrow. With Linked billing, a beta feature on the Claude API, a customer approves the app on Anthropic's approval page so that its Claude organization pays for the usage. Clicking **Cancel** there makes no connection, and the app receives `access_denied` when the browser comes back. The same error arrives when a person who has no organization that they can link returns to the app, and it has other causes beyond those two. A message that doesn't presume the reason, such as "The connection wasn't completed," fits every case better.